Lena manages purchasing for a dental practice and has noticed something uneven. When she asks Claude for one supplier's latest announcement, the answer arrives quickly. When she asks for a comparison of five sterilizer brands across reviews and recent news, she waits longer and considers restarting the chat. Both requests use web search, the Claude app feature that lets supported models such as Opus 5 ground their answers in live web content. Search times in web search may vary based on query complexity, so a difference between these two questions is within normal behavior. During a search, Claude shows an indicator that it is searching the web, processes multiple sources to find relevant content, and then replies with citations and source links. Lena watches for that indicator and lets the comparison finish.